# Decision guide: which tool moves local data in Claude Desktop on 3P?

Claude Desktop on 3P, the desktop app configured for a third-party inference provider, keeps history on the device. Apart from SSH remote sessions and any export or copy someone made, that device holds the only version, so deleted history is unrecoverable. History also doesn't follow a user to a new computer, which is why users should talk to IT before switching. Two tools move local data, and they solve different problems.

**Same computer, new configuration: automatic import of earlier third-party sessions.** Choose it when the machine already ran Claude Desktop on 3P under another setup, for example an MDM pilot now moving to the Enterprise Admin Console.

- It runs in the background, once per computer.
- It carries local data such as sessions, projects, and memory.
- It's on by default in console organizations (Capabilities > Claude.ai data import > Automatically import earlier third-party sessions).
- Outside the console, it runs only when an organization ID is configured and an admin sets `automatic3pImport`.

**Different computer: session export.** Choose it when a user changes devices.

- It saves sessions, projects, memory, scheduled tasks, skills, uploaded plugins, and similar data to an unencrypted zip file. Claude Code CLI sessions are excluded.
- An admin sets `exportEnabled` under `claudeAiImport`, which works only if `enabled` is `true` too.
- The import wizard on the receiving device reads the zip. That device needs the same operating system and organization, and both devices need 4.23118.0 or later.
- The zip can't be imported if import is limited to specific organizations.

**History still in claude.ai: the import wizard.** Automatic import doesn't bring over claude.ai history, so each user runs the wizard for it.